A museum's web developer, Tomás, built a helper that answers visitors' questions from exhibition catalogues using Claude. His script splits every catalogue into pieces and converts them all to numbers again each time someone types a question. That repeats work that a retrieval-augmented generation (RAG) pipeline does only in advance.

Three steps are preprocessing: chunking the source text, generating an embedding (a numerical representation) for each chunk, and storing the embeddings in a vector database. Once those are finished, the pipeline pauses and waits for a user to submit a query. Only then do the remaining steps run: embedding the query, finding the most similar stored embeddings, adding the relevant chunks to a prompt with the question, and sending that prompt to Claude. Tomás should move his catalogue processing into a separate job that completes before visitors arrive, leaving just the query steps in his request handler.